Prompts and Claude's outputs are not stored when the Claude API enforces a tool's schema. The grammar pipeline behind that enforcement caches only the JSON schema, with a limit of up to 24 hours counted from the schema's last use. These terms describe strict tool use (`strict: true` on tools), whose zero data retention (ZDR) eligibility is qualified. Covered Models are subject to restrictions.